`tool_use` and `pause_turn` are `stop_reason` values in a Claude API Messages response, and both leave work to be continued. A `stop_reason` of `"tool_use"` means that Claude wants to call a tool, so the application executes that tool and then continues the conversation. The value `"pause_turn"` belongs to agentic flows: it indicates that the model paused and that it can be resumed.